**Q: What arguments does `unstable_v2_resumeSession` take, and what comes back?**

It takes the ID of an existing session as a string, then an options object with a `model` string (additional options are supported). It returns an `SDKSession`:

```typescript
function unstable_v2_resumeSession(
  sessionId: string,
  options: {
    model: string;
    // Additional options supported
  }
): SDKSession;
```

You use the returned session with `send()` and `stream()`, and you can ask Claude about earlier turns:

```typescript
await using resumedSession = unstable_v2_resumeSession(sessionId!, {
  model: "claude-opus-4-7"
});

await resumedSession.send("What number did I ask you to remember?");
for await (const msg of resumedSession.stream()) {
  // handle each message
}
```

This function belongs to the V2 session API of the TypeScript Agent SDK, which exists through 0.2.x and was removed in 0.3.142. Newer code resumes with `query()` and `options.resume`.